Claude Code 2.1.191 included a performance change for streaming responses. According to the Claude Code changelog, the release reduced CPU usage during streaming by about 37%. The method was coalescing text updates to 100ms. The figure applies to CPU usage while a response is streaming, and it is given as approximate, written "~37%".